**Worked Example: A First Pass in Claude.ai on Missing API Results**

Suppose a paginated API call is silently dropping results. Anthropic's article "Fix software bugs faster with Claude" (October 28, 2025) uses this case, and recommends starting with Claude.ai, the free web interface where it says Claude Sonnet 4.5 analyzes pasted errors. The purpose is to study error patterns and gather hypotheses before committing to time-intensive debugging.

The habitual opening move is to search logs in a tool like Splunk or ELK. By Anthropic's account, that approach pays off when the error message clearly identifies the faulty code and the logs include enough business context. It runs into limits because production log volumes are massive and require domain expertise, and because stack traces reveal where a failure occurred without explaining why validation rules fired or what external services sent back.

**Step one: list the failure modes.** These are the scenarios that trigger specific errors, such as timeouts, rate limiting or missing fields. The developer asks, "What could cause pagination to silently drop results in this API call?" In the article's example, Claude outlines common culprits like cursor mishandling, connection limits and race conditions, which gives a focused set of issues to investigate.

**Step two: rank the causes.** The developer pastes in cryptic error logs and requests "probable root causes ranked by likelihood." Anthropic says Claude then highlights the service, configuration change or code path responsible. Its illustration of the outcome is a team that receives "check rate limiting in auth service" in place of "investigate API failures."

Other bugs open the same way. The article's sample questions include "Here's a test failure from CI. What could be causing it?" and "Why might this Redux selector return undefined sometimes?"